# Migration plan: one repository, three kinds of code, `anthropic` Python SDK 1.x

Our repository holds a web application, a published helper library and a pytest suite. All three touch the `anthropic` Python SDK, whose 1.x line replaced `httpx` with its fork `httpx2`. Each part gets its own treatment.

**Web application: alias.** The application catches the same exception types and reuses the same clients for Claude API calls and for other services. Sharing clients, transports or exception types is the case in which `httpx2.alias_httpx()` is preferred over per-module import edits. It opens the entry point, ahead of any `httpx` or `httpcore` import:

```python
import httpx2

httpx2.alias_httpx()
```

From then on `import httpx` returns the `httpx2` module, `httpx.Client is httpx2.Client` is true, and our code uses the classes the SDK uses.

**Helper library: edit imports.** The alias alters how `httpx` and `httpcore` resolve for the whole process and is reserved for applications. The library switches its SDK-related imports to `httpx2` and never makes the call for its users.

**Test suite: early plugin.** The tests rely on `respx`, which patches `httpx`, so the alias must run before it loads. A file `tests/_alias_httpx.py` contains the same two statements shown above, and `pyproject.toml` loads it:

```toml
[tool.pytest.ini_options]
addopts = "-p tests._alias_httpx"
pythonpath = ["."]
```

If `addopts` already has a value at merge time, the plugin flag is added to it and the value is not overwritten. A move to `pytest.ini`, `setup.cfg` or `tox.ini` would work the same way.